**Code review: a Message Batch result reader in Python**

This pull request reads the output of a batch submitted through Claude's Message Batches API. `client` is an `anthropic.Anthropic()` instance and `message_batch` is a batch that has ended.

```python
for result in client.messages.batches.results(message_batch.id):
    msg = result.result.message
    print(msg.content[0].text)
```

**Comment 1: the loop assumes success.** Each item has a `result.result.type` of `"succeeded"`, `"errored"`, `"canceled"` or `"expired"`. Read `result.result.message` only in the `"succeeded"` case.

**Comment 2: the first content block is assumed to be text.** Filter on `b.type == "text"` and supply an empty string as the default.

**Comment 3: the output drops `custom_id`.** That field is the identifier we gave each request. Without it, a printed line can't be traced to its input.

**Comment 4: failures need different treatment.** The API error is nested at `result.result.error.error`. A type of `"invalid_request_error"` is a validation failure, so the request must be corrected before another attempt. Other types are server errors and are safe to retry. An `"expired"` request has to be resubmitted.

Suggested replacement:

```python
for result in client.messages.batches.results(message_batch.id):
    match result.result.type:
        case "succeeded":
            msg = result.result.message
            text = next((b.text for b in msg.content if b.type == "text"), "")
            print(f"[{result.custom_id}] {text[:100]}")
        case "errored":
            api_error = result.result.error.error
            if api_error.type == "invalid_request_error":
                print(f"[{result.custom_id}] Validation error - fix request and retry")
            else:
                print(f"[{result.custom_id}] Server error - safe to retry")
        case "canceled":
            print(f"[{result.custom_id}] Canceled")
        case "expired":
            print(f"[{result.custom_id}] Expired - resubmit")
```

**Comment 5: check the interpreter version.** The `match/case` statement needs Python 3.10 or later. If this service runs on an earlier release, write the same four branches as an `if/elif` chain.